**A "truncated" label is useless to me, since I need the full document. Once Claude's output is cut off, am I stuck with the fragment?**

You aren't. When token limits or the context window cut off a Claude Messages API response, shown by a `stop_reason` of `max_tokens` or `model_context_window_exceeded`, your application has a choice. It can append a notice so the reader knows the output is incomplete, or it can continue generating from where the response left off. The second path suits a case like yours, where the whole text is required. For `max_tokens`, raising the limit is a further option.

If the request enables Resumable Messages, a beta feature in which one turn can span several requests, use that feature's steps for these stop reasons.